**Pitch Agent managed-agent template**

The Pitch Agent managed-agent template lives in the `managed-agent-cookbooks/pitch-agent` directory of Anthropic's GitHub repository anthropics/financial-services. It takes comps (comparable companies), precedents (precedent transactions) and an LBO (leveraged buyout analysis) through to a branded pitch deck, end to end. The template has the same source as the `pitch-agent` Cowork plugin. Its directory is the Managed Agent cookbook for `POST /v1/agents`, the request used when the agent is deployed as a Claude Managed Agent.